**Question:** How should one Python loop end correctly for both the users list and the sessions list in the Claude Compliance API?

**Answer:** Both lists use the `page` token, so pass the previous response's `next_page` value unchanged. The stop signal differs. On endpoints such as users, stop when `has_more` is `false`. The session endpoints return no `has_more`, so stop there when `next_page` is `null`. In this sketch, `fetch` is your own function that sends the request and returns the parsed JSON, and `handle` processes a page:

```python
params = {}
while True:
    body = fetch(path, params)
    handle(body)
    if "has_more" in body:
        if not body["has_more"]:
            break
    elif body["next_page"] is None:
        break
    params["page"] = body["next_page"]
```